**Added tools that the Ruby tool runner does not execute**

A "not found" error result can appear after a client tool with no code behind it is added to the Anthropic Ruby SDK's beta tool runner (`client.beta.messages.tool_runner`). The runner forwards a raw definition unchanged and never executes it, and if an existing tool shares the name, that tool stops running too. The same pass-through handling applies to server tools such as `{type: "web_search_20250305", name: "web_search"}`. These are the rules for raw definitions given to `#add_tools`, which requires the `inline-tools-2026-09-15` beta.